**Shell behind approval, web tools off, file tools server-evaluated**

Three requirements can be met in one Claude Managed Agents definition: shell commands need approval, neither web tool is available, and calls to `read`, `write`, `edit`, `glob` and `grep` are judged by the server. The last requirement becomes the toolset default, `auto`. The first two become per-tool overrides in the `configs` array of `agent_toolset_20260401`.

```json
{
  "name": "Ops Agent",
  "model": "claude-opus-5-6",
  "tools": [
    {
      "type": "agent_toolset_20260401",
      "default_config": { "permission_policy": { "type": "auto" } },
      "configs": [
        { "name": "bash", "permission_policy": { "type": "always_ask" } },
        { "name": "web_fetch", "enabled": false },
        { "name": "web_search", "enabled": false }
      ]
    }
  ]
}
```